**`env_exclusions` in `srt-win profile status`**

`env_exclusions` is where `srt-win profile status`, in the Anthropic Sandbox Runtime's Windows alpha, records credential stores moved by environment variables such as `CARGO_HOME` or `GNUPGHOME`. The values come from the environment in which `srt-win profile grant` runs. A later run never drops them, whether the variable changes, disappears, or `--replace-excludes` is given; they stay until the grant is forgotten. A variable set after the grant counts only from the next `srt-win profile grant`. Until then a moved cargo home is not offered as `CARGO_HOME`, which the status reports under `env_withheld`.